When an integration adds or deletes an emergency address in Zoom Phone, adds emergency service locations in a batch, updates one of those locations, or deletes an emergency location, it is calling emergency-related Zoom APIs. The Zoom plugin, a Claude plugin for Zoom integrations in the anthropics/knowledge-work-plugins repository, lists these APIs under the classic OAuth scope described as "View and manage all users' phone information", which is `phone:write:admin`.